Two features of a property-maintenance app start agent runs: one analyses an uploaded repair log, and the other calls a contractor's tool server. The developer has two unrelated launch functions and suspects that most of the code could be shared.

With Claude Managed Agents in Python, both cases call `client.beta.sessions.create` with a common base. `agent` names an existing agent, as `agent.id` or as `{"type": "agent", "id": agent.id, "version": agent.version}`. Alongside it go `environment_id=environment.id` and `async_tools={"type": "enabled"}`. The last argument varies: `resources` mounts files, and `vault_ids` attaches the vaults that hold credentials for MCP (Model Context Protocol) servers.

```python
base = dict(
    agent=agent.id,
    environment_id=environment.id,
    async_tools={"type": "enabled"},
)

log_session = client.beta.sessions.create(
    **base,
    resources=[{"type": "file", "file_id": file.id, "mount_path": "/data.csv"}],
)
mcp_session = client.beta.sessions.create(**base, vault_ids=[vault.id])
```